**Medium effort by default for Mythos Preview and unrecognized model names**

Medium replaced high as the default effort for several models in Claude Code 2.1.359, dated January 5, 2027. The change brought them in line with current models. It covered Mythos Preview as well as any model name Claude Code can't recognize, such as a Foundry deployment name or a gateway alias. A user who prefers the previous high level gets it by running `/effort high`.